`samples.jsonl` ships with every domain in the Claude Cookbook guide "Content policy enforcement with Claude". It holds submissions, some with creative images, along with the decision expected under that domain's policy. To measure accuracy, the Python notebook extracts fields for each sample, evaluates the rules, compares the decision with the label and lists the rules that fired.

```python
for s in samples:
    image = dom["dir"] / s["image"] if s.get("image") else None
    f = extract_fields(
        s["submission"], dom["schema"], doc.get("derived_fields", {}), image_path=image
    )
    v = evaluate(doc["rules"], f, s["context"])
    ok = v.decision == s["expected"]
    fired = ", ".join(r.rule_id for r in v.fired) or "—"
```